The lookback in Claude prompt caching, a backward search of at most 20 positions from a `cache_control` breakpoint, has an important limitation: it can find only entries that earlier requests already wrote. Once a growing Messages API conversation moves its breakpoint 20 or more blocks beyond the last write, that write falls outside the search. The safeguard is a second breakpoint closer to that position, added from the start so that a write accumulates there before it is needed.